US-only inference, the Claude Enterprise setting that keeps model processing within the United States, is locked in the on position for certain organizations. This applies when the organization previously opted out of global routing or has US-only inference requirements in its contract. In either case the setting is already on and cannot be changed. The organization's existing pricing terms continue to apply, and its account team is the contact for questions.